A first-time founder keeps getting odd, weak results from his AI coding sessions and cannot tell why. Jack Stettner, CTO of Ambral, pointed to a likely cause in Anthropic's November 2025 article on YC startups building with Claude Code: "When I've seen output that was unexpected or low quality, it's generally due to a contradiction that I have in a prompt somewhere." His advice to founders was to manage context deliberately. That involves two choices: what information goes into a system prompt, and when to start a new conversation. The reason he gave is that "you don't want to cloud your context." Following that advice, the founder would reread his prompts for instructions that conflict, since Stettner warned that any contradictions in a prompt lead to lower quality output.